Step two of `/maker-setup`, the Cardputer onboarding command in the cwc-makers plugin of anthropics/claude-plugins-official, tells Claude to invoke the `m5-onboard` skill, which is the plugin's provisioning playbook, and to follow it. Following it means running this script from inside `build-with-claude/`, the directory fetched in step one:

```
onboard/scripts/onboard.py --apps buddy
```

Claude is also told to surface the download-mode button prompt to the user. The plugin's README describes that button press, on the back of the device, as the one physical step.